Look it up or be notified: October 2026 brought both options for learning that Anthropic had restricted or banned an end customer's user profile on Claude Platform. For lookups, October 21 added two profile fields, `enforcement_status` and `enforcement_actions`, and the list filter `enforcement_status[]` for open restrictions or bans. For notifications, October 20 added the Admin API's organization webhooks, a beta that used the `webhooks-2026-10-07` header and required asking your Anthropic account team for access.